**The compaction block at the start of `messages`**

A compaction block is what the Claude API returns when on-demand compaction summarizes older turns of a conversation. It goes first in `messages`, and the messages it summarizes are removed. On models with preserved thinking, such as Claude Opus 5.6 and Claude Sonnet 5.6, edits to earlier history can invalidate later thinking blocks, and this API-written summary lets recent turns stay with their thinking. That outcome depends on meeting on-demand compaction's conditions for kept thinking.